**Changed forceLoginOrgUUID, Claude Desktop still behaves the old way. Why?**

*Pushed a new org UUID to the policy. App was open the whole time. No difference.*

Claude Desktop reads `forceLoginOrgUUID` when it launches, so an app that stayed open is still using the value it read at startup. Quit Claude Desktop and reopen it to pick up the change. This key is the system policy that Team and Enterprise administrators use to require that a login belongs to a specific organization or to one of several listed organizations. After the restart, you can confirm which value the app picked up by going to Help > Troubleshooting > Generate Diagnostic Report.